**How do I get more of Claude Desktop's own logs into our collector in Claude for Government? Would conversation titles come along?**

Raise **Application event level (Claude Desktop)** on the admin portal's **Config** page. It controls how much of Claude Desktop's own event log goes to your agency's OpenTelemetry collector, in addition to usage telemetry. The choices are **Off**, **Errors only**, **Warnings and errors**, **Informational**, and **Debug**, with **Errors only** as the default.

Titles enter the picture at the two highest levels. At **Informational** and **Debug**, the application events also include each conversation's title. The title text itself is sent only when **Prompts** is selected in **Telemetry content capture**, the setting that picks which content is added to telemetry.